The § 2254 habeas petition appears in the federal plausibility bands of Anthropic's legal-clinic plugin with a 1-year statute of limitations. The typical range is about 1 year from final state judgment or new fact/law. The row cites 28 USC § 2244(d) and notes that tolling rules are involved. As with the other bands, this is a rough window for flagging a student's implausible due date, and the plugin does not compute the deadline.